**Our warehouse system knows where every shipment is, and I'd love for customers to just ask Claude about theirs. What feature connects the two, and how much of our code does Claude get to see?**

Create a user-defined tool in the Claude API. You write a schema for the shipment lookup, your application runs the lookup when Claude requests it, and you return the result. The same approach covers any application-specific logic, whether that's a database query, an HTTP call or a file write. It is also the most common case: user-defined tools account for the vast majority of tool-use traffic.

Claude receives two things only, the schema that you provided and the result that you returned. The implementation behind the tool never reaches the model.